Routine bookkeeping in QuickBooks Online includes sorting bank transactions into categories, reconciling accounts, getting invoices out to customers and running reports. A user who wants to do this everyday accounting work inside Claude can find a plugin for it in the Claude marketplace on claude.com, where it appears as the Intuit QuickBooks Plugin.